**Q: Since the commerce agent blueprint comes from Anthropic, I figure it's a supported product: they maintain it, there's an SLA, and we can contribute fixes back. Do I have that right?**

No on all three counts. Anthropic describes its blueprint for commerce agents on Claude as an open reference implementation, not a supported product. Anthropic doesn't maintain the repository and doesn't accept contributions to it. There is also no service level agreement on the reference code itself. The arrangement is that a company forks the repository and owns what it builds from that fork.